**Starting `/code-review` with plain words in Claude Code**

`/code-review`, which reviews a change in a clean context with none of the session's history, does not always have to be typed. In Claude Code you can ask in plain words, and Claude can start the same review from the request:

```
Review the changes you just made. Report problems; don't fix anything yet.
```

If Claude answers inline instead of starting a review, run `/code-review` yourself.